Until an Owner changes the defaults, a staff member on a Claude Team or Enterprise plan can share a project or open it to the whole organization, since both kinds of sharing start out allowed. Most organizations can leave this alone. A nonprofit whose teams handle confidential casework is the exception and should remove the organization-wide option by going to Organization settings > Data and privacy and switching off Public projects.